**A teammate told me the computer toolset has to be the only thing in `tools`. I'd like Claude to have a shell and file editing too. Am I stuck making separate requests?**

You aren't. A Claude Messages API request can list other tools in the same `tools` array as `computer_toolset_20260801`. The two that Claude (for example `claude-opus-5-6`) typically uses alongside computer use are the bash tool and the text editor tool. In the Python SDK, the argument looks like this:

```python
tools=[
    {"type": "computer_toolset_20260801"},
    {"type": "text_editor_20250728", "name": "str_replace_based_edit_tool"},
    {"type": "bash_20250124", "name": "bash"},
],
```

Notice that the text editor and bash entries each include a `name`, while the computer toolset entry consists of `type` alone. Both companions are optional, and the toolset works without them.